HIPAA readiness covers fast mode on Claude Platform: the feature's HIPAA status is "eligible". Fast mode is the option that runs a supported Claude model, such as Claude Opus 5.5, with a faster inference configuration at premium pricing. The endpoint to which this eligibility applies is the Messages API endpoint `/v1/messages`, called with `speed: "fast"` set on the request.